**`crossSessionLoopGuard` and `CLAUDE_CODE_CROSS_SESSION_LOOP_GUARD`**

`crossSessionLoopGuard` is a Claude Code setting, also offered as a `/config` option, that lets long exchanges, bursts and repeats of messages between your sessions through. It was added in Claude Code 2.1.361 on January 6, 2027. The same version added `CLAUDE_CODE_CROSS_SESSION_LOOP_GUARD`, which changes the limit on long exchanges between sessions in a cloud environment.